Sometimes one geography should serve a whole workspace, and sometimes the choice varies from call to call. Claude's Messages API handles both cases. For the workspace-wide case, the Console has a `default_inference_geo` setting, though Claude Models on Google Cloud (Anthropic managed) does not allow workspace inference geo settings to be configured. For the call-by-call case, each request body on a supported model can name `"global"` or `"us"` as the place where inference may run, using the data residency parameter `inference_geo`:

```json
"inference_geo": "global"
```